**I figured only new Claude Tag sessions would hear about a Bundle I attach in the middle of the workday. Is that how it works?**

No, running sessions are told too. Once you attach a Bundle, a named set of access such as connectors and repositories, Claude Tag tells the sessions already running in that Slack channel or workspace that their access changed. This holds for channel attachments and workspace attachments alike. You may be thinking of a different operation: when you update a Bundle's instructions, only sessions that start after the update get the new text. Attaching through the Claude Tag API is a beta capability for Claude Enterprise organizations only.